Changing an escalation threshold or a playbook preference after setup does not require repeating the whole interview in Anthropic's corporate-legal plugin. A plain request such as "change my escalation threshold to Y" or "update my playbook to prefer X" is enough for the relevant skill to record it in the practice profile, the plugin's config file. Hand edits to that file also work, and one part can be asked again by running `/corporate-legal:cold-start-interview --redo <section>`. These routes are described in the note that the cold-start-interview skill, in the claude-for-legal repository, has Claude give once the profile is written.